**I just made my index while following the Claude Cookbook Pinecone tutorial, and the stats show zero vectors. Did creation fail?**

No, zero is the expected value at that point. In the February 2024 Python notebook on retrieval-augmented generation with Pinecone, the index statistics are viewed right after connecting:

```python
index = pc.Index(index_name)
time.sleep(1)
# view index stats
index.describe_index_stats()
```

Here `pc` is the Pinecone client and `index_name` is `"amazon-products"`. A newly created index should report a `total_vector_count` of 0, because no vectors have been added yet. Creating the index and filling it are separate steps: vectors arrive later, when the notebook embeds the Amazon product descriptions with Voyage's `voyage-2` model and uploads them with `index.upsert`.